The workspace's **Encryption key** setting is the optional piece of Enterprise Frontier Safeguards (EFS, beta) setup on Claude Platform on AWS. Selecting a customer-managed key there encrypts your data with a key you own; leaving it alone means the workspace relies on an Anthropic-managed key. The bucket is different, since EFS can't be used without your own. Attaching a key can't be reversed and it disables some features, so read up on the limitations of customer-managed keys before you save.